Previewing and reversing edits are both covered by one sentence in a Claude marketplace listing: "Every edit plays in the chat, and you can undo any change." The wording is "every" and "any", so the claim applies to all edits and all changes. The product described is Cardboard, an AI video editor for turning raw footage into finished videos.